**Giving a gateway alias the right effort levels in Claude Desktop**

A third-party deployment of Claude Desktop may list a Model ID that the app can't match to a Claude model, such as a gateway alias. To give that ID the effort levels and limits of the model behind it, an administrator names the model in `behavesAs` on the ID's `inferenceModels` entry. This key arrived in v4.29.0 on 2026-10-27. Administrators should expect that the `modelPicker` value in each person's own Claude Code settings stops applying to sessions as soon as a single entry uses `behavesAs`.